**`/invite @Claude`**

The command `/invite @Claude` adds Claude Tag to a private channel where Claude is not already a member. It is run in the channel itself:

```
/invite @Claude
```

A typical use is to pick a recurring task that belongs in a private channel, invite Claude there, and then run the task. If Claude is already a member of the channel, the command is not needed.